Read the record, validate its mandates, retrieve similar decided cases, check the sender for fraud-ring patterns, then decide once: that is how each transaction is meant to be reviewed in the Claude Cookbook's MongoDB Atlas recipe for Claude Managed Agents. The four custom tools behind those steps are `get_transaction`, `verify_mandates`, `hybrid_search_similar_frauds` and `detect_fraud_ring`, the last one given the sender's `account_number`. After weighing the evidence, one terminal call is allowed, either `escalate` (to a human) or `record_decision`. Failed mandates cut the sequence short with a rejection. The agent's system prompt, `SYSTEM`, defines this order.